A customer wants her money back for a purchase and expects to be handed instructions, then told to wait for a staff member. With Decagon's Claude-powered support agents, the process is described differently. Anthropic's Decagon case study says end-users resolve issues without human intervention in most cases.

Ashwin Sreenivas, Decagon's CTO and co-founder, explained that the agents complete tasks for customers in addition to answering questions. He used a refund as his example: "Rather than giving instructions for a refund, the agent checks your eligibility, processes the refund through the payment system, and handles all the steps a human agent would have done." From the customer's perspective, he said, it is as good as talking to a skilled support representative.